**How can I tell whether Claude held back findings on a re-review?**

*New to Claude Code Review here. After my last push the automatic review was short. Is there any way to know if it found things and just didn't post them?*

Yes, read the review body, which is the summary Claude Code Review posts alongside its inline comments on the GitHub pull request. A later review that starts by itself, such as one triggered by a push, narrows its focus to recent changes and posts fewer minor and pre-existing findings. When that causes it to leave findings out, the review body has a sentence counting them. To see those findings, comment `@claude review`, which reviews the whole pull request again.